`next_page` and `page` work together to paginate the Claude API's beta List Workspaces For Service Account endpoint. Each response includes `next_page`, an opaque cursor, meaning a string that is passed back unchanged. Supplying it as the `page` query parameter on the following request fetches the next set of workspace memberships:

```
GET /v1/organizations/service_accounts/{service_account_id}/workspaces?page={next_page}
```

Here `{next_page}` stands for the cursor from the previous response. Once no more results remain, `next_page` is null.